An insurance brokerage's assistant pulls passages for Claude to answer from, a pattern called RAG (retrieval-augmented generation). Half its questions concern carriers' financial statements and half concern court rulings. The developer planned one input size limit and small 256-number vectors for both.

Anthropic offers no embedding model, but Voyage AI by MongoDB has two domain-specific ones, both listed under its previous generation. `voyage-finance-2` is optimized for finance retrieval and RAG and has a 32,000-token context length. `voyage-law-2` is optimized for legal retrieval and RAG, with a shorter context length of 16,000 tokens.

Both parts of the plan need changing. A ruling must fit within half the length allowed for a financial statement, and each model produces only 1024-dimensional embeddings, so 256 is unavailable. Because they are previous-generation models, the developer should check their lifecycle status in MongoDB's documentation.